Beatriz, a cloud architect at a retail company, is told that her team will access models through Amazon Bedrock powered by Mantle. She needs to know whether Claude Code, the terminal coding agent her developers use, supports that route and how to switch it on.

Support arrived in Claude Code 2.1.94. It is enabled with a single environment variable, `CLAUDE_CODE_USE_MANTLE`, set to `1`. A developer can set it in the shell and then start Claude Code from the project directory:

```bash
export CLAUDE_CODE_USE_MANTLE=1
claude
```

Beatriz puts two requirements in her rollout note: machines must run version 2.1.94 or later, because that release added support for Amazon Bedrock powered by Mantle, and the variable must be set exactly as `CLAUDE_CODE_USE_MANTLE=1`.